A member of an amateur investment club has been asked to say whether a stock looks expensive and what each share actually represents. She wonders which measures a Claude skill could work out for her presentation.

The analyzing-financial-statements skill, kept in Anthropic's claude-cookbooks repository, answers the first question with five valuation ratios: P/E (price to earnings), P/B (price to book), P/S (price to sales), EV/EBITDA and PEG. It answers the second with three per-share metrics: EPS (earnings per share), book value per share and dividend per share. She can specify just these eight measures when she provides the company's figures. One of the skill's own limitations belongs in her talk too: historical data doesn't guarantee future performance.